Ben, a language tutor, is assembling an agent in the freeform breakout of Anthropic's Agent SDK workshop. He has already written `calendar.json` for his lessons by hand, and he also wants the agent to have a place to keep things it should remember. He searches for a template for that file, finds none, and considers guessing at a format.

He does not have to write it. The `memory` tool category creates `memory_store.json` automatically at runtime, meaning while the agent is running. That differs from categories such as `schedule`, `knowledge`, `support` and `ops`, whose JSON files participants supply themselves in the intentionally empty `02-breakouts/freeform/data` directory.

Ben enables `memory` alongside `schedule`, keeps his hand-written `calendar.json`, and lets `memory_store.json` be created for him.